**`disabled_features` in Claude for M365**

`disabled_features` is a configuration key that turns off individual features of the Claude for M365 add-ins for an organization's users. Its values are slugs, short identifiers such as `thumbs` or `file.upload`. Set as a manifest parameter, it is a comma-separated list that applies org-wide. Returned from a bootstrap endpoint (a service that supplies configuration to the add-in), it is a JSON array and can vary per user. The add-in ignores slugs it does not know, so a slug from a newer add-in version is safe to set on an older deployment.